**Q: How can I tell whether our Google Workspace email mismatch in Claude is a configuration problem or just a few odd accounts?**

Count who is affected. If most or all provisioned people share the same email format mismatch, you have a systemic attribute mapping problem, and the fix is in your identity provider's SCIM attribute mapping. If only one or two people are affected, the issue is likely specific to those accounts, so check their profiles directly. The mismatch means that SCIM provisioning and SAML single sign-on send Claude different email values for the same person. It concerns Enterprise plans and Console organizations that use SCIM provisioning.